"Which of these is my laptop and which is the conference-room PC?" a field inspector asked the help desk, looking at two browser sign-ins to Claude for Government. He expected to see a machine name or a city next to each one.

The **Sessions** tab in the Claude for Government web portal does not carry that information. Its list of active sign-ins, called sessions, omits IP addresses, locations, device names and browser details. The inspector can tell a browser session from an application session, and he can see when each one started, but he cannot tell two browser sessions apart by device. His practical clue is the start time: if he remembers using the conference room at ten, the row that began then is the likely match. The one he is on right now is labeled **this session**.